A Go developer who defines a tool for Claude can avoid writing its input schema by hand. Annotating the fields of the input struct with `jsonschema` tags is enough, because the Claude API Go SDK derives the schema from them. For example, the tag `jsonschema:"required,description=The city name"` marks a field as required and describes it. This automatic generation belongs to the SDK's beta tool runner, `BetaToolRunner`, whose tools are built with the `toolrunner` package.